**What replaces `/v1/organizations/tunnels` in the Claude API**

Callers of the Admin API endpoints at `/v1/organizations/tunnels` can keep using them during a migration window, but those endpoints have been superseded. In the replacement, a tunnel is created with POST `/v1/tunnels` (Create Tunnel), and this header is mandatory:

```
anthropic-beta: mcp-tunnels-2026-06-22
```

The replacement is the Claude API's Tunnels API. Its status is research preview, and Anthropic warns that it may change with no deprecation period.